When conversions attributed by X Ads (Twitter Ads) need to be shown along with observed site/CRM results, Claude can be instructed to build a side-by-side ledger. That ledger records dates, currency, event and date basis, then click/view windows, models, coverage and deduplication, and finally revenue and maturity. The instruction comes from `x-ads-attribution`, one of the 12 read-only skills in the X Ads - Automations.app plugin on the Claude marketplace.